A preview link comes back to the user once edits to a Flint-managed website are complete. Before that point, background agents are making the changes to the site, and their progress is being monitored. Running those agents, tracking how far they have gotten and handing over the preview links are all jobs of the Flint plugin, which is listed in the Claude plugin marketplace.